**QA signed off on an Agent Skill change, and then we found that the test environment was pinned to last month's version. How should we have configured it?**

Point development and testing at the latest version of the Skill. Those environments exist to validate changes before they are promoted to production, and a test environment pinned to an older version never exercises the change you intend to ship. On the Claude API, a request that omits `version` uses the latest version of the Skill. Production follows the opposite rule: pin each Skill there to a specific version, so that a newly uploaded version does not reach live agents until you promote it.